# Postmortem: eval cases exported without their system prompts

**Summary.** A job built evals from Claude API OpenTelemetry traces, and its longest cases came out with no system prompt and no opening messages.

**How the job worked.** Tracing ran in Full content mode, which puts prompts and responses on spans. For every Messages API request, the job read three attributes of the `anthropic.messages.create` server span:

| Attribute | Holds |
|---|---|
| `gen_ai.system_instructions` | the system prompt |
| `gen_ai.input.messages` | the request's messages |
| `gen_ai.output.messages` | the response |

**Cause.** A span holds at most 0.75 MB of content by default, which covers a 200k-token context window of English text. The affected conversations were larger. Content over the limit is shortened by the SDK or the API, and on request spans the system prompt and the earliest messages go first. Each damaged span had `anthropic.content.truncated` set to `true`, and the job never checked it.

**Related findings.** Tool spans are shortened from the other direction, losing blocks from the end of the result. Images and documents are recorded only as their type, so the job could not recover attachments from span content.

**Fixes.**

1. The job now skips any span whose `anthropic.content.truncated` is `true`.
2. Our observability platform accepts larger payloads, so we raised the destination's limit in the Claude Console. Removing the limit was also an option. For scale, a full 1M-token context window takes about 4 MB.
3. We raised the limit in the Anthropic SDK as well. The option is `traces.max_content_bytes`. Our TypeScript service spells it `traces.maxContentBytes`, as Java and PHP do, while C# uses `Traces.MaxContentBytes` and Go uses `option.WithOpenTelemetryTracesMaxContentBytes()`.